Lena, a team manager at a consultancy on Claude Enterprise, remembers that her group received a colleague's Plugin in the spring. The access report that IT pulled from the Claude API shows last week's date instead, and she suspects a bug.

The date may well be correct. In List Plugin Shares (`GET /v1/organizations/plugins/{plugin_id}/shares`), each share has a `granted_at` date-time field recording when the share was given. A share whose role is later changed in claude.ai is re-granted, and `granted_at` then carries the time of that change instead of the original grant time.

If the role on her group's share was changed last week, the report shows last week. Whoever builds reports on this Plugins API endpoint should not label `granted_at` as the date of first access, since it reflects the latest grant, including re-grants caused by role changes.